**Q: My understanding is that Leadfeeder's Claude connector is basically a way to pull cold prospects out of a big database. Is that the idea?**

That isn't how Leadfeeder presents it. Its listing in the Claude marketplace says: "Start from the demand your website already creates, not a cold database." The starting point it describes is the set of companies already visiting your site, which Leadfeeder identifies and assesses for fit with your ideal customer. Leadfeeder does have a B2B (business-to-business) database, and it says it supplies business contact data from it. In the workflow the listing describes, though, you first find right-fit companies showing interest, see what they viewed, and then enrich those companies with the right contacts.